**Modeling skills in the financial-analysis plugin of Claude for Financial Services**

Claude for Financial Services is Anthropic's repository (anthropics/financial-services) of reference agents, skills and data connectors for finance workflows. A skill holds domain expertise and step-by-step methods that Claude draws on automatically when relevant, while a slash command is an action the user triggers explicitly. The repository's Skill & Command Reference lists the skills and commands of four vertical plugins: financial-analysis (core modeling, Excel, deck QC), investment-banking (deal materials and execution), equity-research (coverage and publishing) and private-equity (sourcing through portfolio operations). Not every skill comes with a slash command.

Four modeling skills sit in financial-analysis. The comps-analysis skill, called with `/comps`, performs comparable company analysis with trading multiples. Discounted cash flow (DCF) valuation, including the weighted average cost of capital (WACC) and sensitivity analysis, belongs to dcf-model and `/dcf`. A leveraged buyout model comes from lbo-model through `/lbo`, and 3-statement-model (`/3-statement-model`) populates 3-statement financial model templates.

Two skills address spreadsheet quality. The audit-xls skill audits Excel models through formula tracing, hardcode detection and balance checks, and its command is `/debug-model`. Its companion clean-data-xls normalizes and cleans tabular data in Excel and has no command.

The plugin also reaches beyond the spreadsheet. The competitive-analysis skill (`/competitive-analysis`) covers competitive landscape and market positioning, and skill-creator is a guide for creating new skills, again with no slash command.

Nothing in the repository constitutes investment, legal, tax or accounting advice, and users are responsible for verifying outputs.